**Models that preserve thinking blocks by default**

Claude Opus 4.5 and later Opus models, Claude Sonnet 4.6 and later Sonnet models, Claude Haiku 5.5, and every Claude Fable and Claude Mythos model preserve thinking blocks by default. On these models, Claude's earlier reasoning stays in context even when the next user turn adds content that is not a tool result, such as a text reply. The blocks remain part of the cached prefix, so the Claude API prompt cache stays valid.